**Q: Does `claude_skill_disabled` in the Compliance API mean the skill was switched off for our entire organization?**

No, it describes one user's action on their own account. In the `GET /v1/compliance/activities` feed, `claude_skill_disabled` records that a user disabled a skill for their account, and `claude_skill_enabled` records that a user enabled a skill for their account. Beyond the common fields such as `actor` and `created_at`, each has only `skill_id` and `skill_name`, both optional and nullable. Unlike `claude_skill_created`, `claude_skill_deleted` and `claude_skill_replaced`, these two have no `scope`, `owner_user_id` or `skill_version`. For a skill that works as a plugin, `claude_plugin_enabled` or `claude_plugin_disabled` is recorded instead.